**Interleaved subscription messages over MCP stdio**

A Model Context Protocol (MCP) client on stdio can open a new `subscriptions/listen` subscription and then see notifications from an older subscription arrive before the new one is confirmed. Under the 2026-07-28 specification this is permitted. All subscriptions use the same stdio channel, and the acknowledge-first requirement is tracked separately for each ID in `io.modelcontextprotocol/subscriptionId` rather than for the channel as a whole. Among messages with the new subscription's ID, the first one still has to be `notifications/subscriptions/acknowledged`.